**Code review: running a prompt template on a generated test case**

A teammate submitted this Python function for sending a filled prompt template to the Claude API, with `MODEL_NAME = "claude-sonnet-5-5"` and `CLIENT = anthropic.Anthropic()`. Templates mark variables with double braces, as in `{{QUESTION}}`.

```python
def run_case(prompt_template, variables):
    for var, value in variables.items():
        prompt_template = prompt_template.replace(f"{{{var}}}", value)
    response = CLIENT.messages.create(
        max_tokens=8000,
        messages=[{"role": "user", "content": prompt_template}],
        model=MODEL_NAME,
    )
    return response.content[0].text
```

**Brace count.** In an f-string, two braces produce one literal brace, so `f"{{{var}}}"` matches `{QUESTION}` and leaves a stray pair around the value. The Claude Cookbook helper `call_claude_with_template(prompt_template, variables)` uses five on each side, `filled_template.replace(f"{{{{{var}}}}}", value)`, which matches the whole placeholder.

**Reading the reply.** A response can start with a thinking block, so `content[0]` may not be the text. Replace the last line:

```python
return next(block.text for block in response.content if block.type == "text")
```

**What can stay.** One user message with `max_tokens=8000` is what the Cookbook helper sends when it samples Claude's response to a test case.

Plain string replacement is also consistent with the rest of that synthetic test data notebook. Its `format_prompt_template_for_synth_evals` fills the prompt that requests test cases by chaining `.replace()` calls. `{{PROMPT_TEMPLATE}}` receives the user's template. `{{CONSTRUCT_VARIABLES_NAMES}}` receives `construct_variables_names(prompt_template)`, the names joined by newlines. `{{CONSTRUCT_VARIABLES_BLOCK}}` receives `construct_variables_block(prompt_template)`, the tagged output skeleton. When examples are given, `{{EXAMPLES}}` also receives each example's XML from `construct_example_block`, joined by newlines.